An on-call lead at a streaming startup, Ingrid, is writing a runbook for the job that pushes default Claude Code settings. She wants a lookup table so that whoever gets paged for a "bad request" response can recognize the code instead of escalating.

The job uses the Claude API endpoint `POST /v1/organizations/claude_code/managed_settings/rbac_group_default`, which sets, replaces or clears the default Claude Code managed settings. With HTTP status 400, the endpoint can return any of five specific codes, each found at `error.details.error_code` in the response body:

- `cmek_feature_unsupported`
- `cmek_key_disabled`
- `request_body_timeout`
- `settings_document_limit_exceeded`
- `settings_history_limit_exceeded`

Ingrid's table should leave room for general HTTP errors as well, which this endpoint can also return. Her runbook header can note the basics: the Claude Code Managed Settings API is in beta, serves Claude Enterprise organizations only, and needs `anthropic-beta: ce-claude-code-managed-settings-2026-10-06` with an organization-level Admin API key scoped `write:claude_code_managed_settings`.